**Q: I've run webhook consumers before, and in-memory dedup always leaks duplicates. In the claude-quickstarts Modal sandbox demo, am I right that a duplicate slipping through is harmless?**

You are right that nothing depends on the deduplication. The Modal self-hosted sandbox demo in Anthropic's claude-quickstarts repository dedupes webhook deliveries on the event ID in container memory, and this is only best effort because Modal may serve a retry from another container.

Two other properties make that acceptable. Claiming a work item from the self-hosted environment's queue is atomic on the server. A session's Modal Sandbox is get-or-create, so a live Sandbox is reused rather than duplicated. The `session.status_run_started` webhook is only a wake-up signal: each delivery drains everything that is queued.